An engineer building a progress view for a data-analysis agent on Claude Managed Agents resets the screen state only when the session starts running. On turns with several model requests, text from different replies piles into one box.

The event order explains it. A turn opens with just one `session.status_running` event. With event deltas (beta, live previews of response text) enabled and a turn that completes normally, each model request then produces this sequence:

1. `span.model_request_start`
2. `event_start`, announcing the upcoming event
3. The `event_delta` events, carrying text fragments
4. The buffered `agent.message`
5. `span.model_request_end`

The previewed events are interleaved with the connection's other buffered events. Since the sequence repeats per model request, he should reconcile previews at that level: open a box on `event_start`, finalize it on `agent.message`, and close leftovers on `span.model_request_end`.